**`CLAUDE_CODE_PROCESS_WRAPPER`**

`CLAUDE_CODE_PROCESS_WRAPPER` was added in version 2.1.208 of Claude Code, Anthropic's agentic coding tool. With it, two parts of Claude Code, agent view and the background service, honor a corporate launcher. They do so by running every Claude Code self-spawn, meaning each process of Claude Code that Claude Code starts itself, through a required wrapper executable.